# Three HTTP headers that explain Claude API errors

A status and an error type sometimes leave a Claude API failure ambiguous. One request header and two response headers help to settle it.

## `Origin` (request)

Browsers add this header. If a request carries it and a setting on your organization or workspace blocks calls sent directly from a browser, the API returns a 401 that begins `CORS requests are not allowed for this Organization`. Despite the status, your credential isn't the cause.

The rest of the message indicates the kind of setting. The ending `because of custom retention settings` is reserved for data retention arrangements, with zero data retention (ZDR) as an example. All other blocking settings produce `because of its settings`. Modifying the browser request solves neither case, and the call has to be made by your own back end.

## `retry-after` (response)

When this header is present, it says how long to wait before trying again. Its absence matters on a 429 `rate_limit_error`. A 429 caused by reaching your usage tier's monthly spend cap has no `retry-after` header, and requests continue to fail until access resumes. For a decision in code, tell the spend cap from a rate limit by checking the error code.

## `x-should-retry` (response)

The value is `true` or `false`, and the SDK obeys it when it appears. Read it on a 500 `api_error`, the status for an unexpected error inside Anthropic's systems, and skip the retry if the value is `false`. A 500 that keeps returning is a matter for support, who should be given the request ID of a failed call.